A facilities ticketing system at a convention center receives a Slack channel ID with each request, then downloads the entire channel list just to find the matching record.

The Claude Tag API (beta, Claude Enterprise organizations only) has a direct route: add `slack_channel_id` to the channel list request, and it looks up one channel. In Python:

```python
client = anthropic.Anthropic()
result = client.beta.organization.claude_tag.slack_channels.list(
    slack_workspace_id="T01ABCD2EFG",
    slack_channel_id="C05HJKL7MNP",
)
for channel in result:
    print(channel.id)
```

Both query parameters take Slack's own IDs. The channel parameter is `slackChannelId` in Java, `slackChannelID` in PHP, and `SlackChannelID` in C# and Go. This form of the request doesn't page. It ignores the cursor and any valid `limit`, and its response has no cursor, so the ticketing system has nothing further to fetch.